**My customer applied to Anthropic directly and their EFS status is blank**

*One customer applied for Enterprise Frontier Safeguards with Anthropic on their own. Their user profile shows no mark and nothing in `programs.efs`. Did we forget a step on our side?*

A missing mark is normal here, because a customer who applies to Anthropic directly for Enterprise Frontier Safeguards (EFS) has none. Their status field, `programs.efs`, can also stay empty until Anthropic approves them.

Only one check applies to you. Retrieve the individual user profile again without any beta whose name starts with `user-profiles-`, since some of those betas omit `programs`. If the status remains empty after that, ask the customer where their application stands. Looking for a mark or adding one isn't part of the fix for this customer.